A finance-systems engineer named Tomás has been asked why a batch job started slowing down about nine months ago. He has been stuck before, waiting for old logs to be pulled out of cold storage before he could search them, and he wants to know whether the platform his company uses will make him wait again.

Bronto, whose connector is listed in the Claude marketplace, describes itself as an observability data platform built for petabyte scale. By its own account it offers sub-second search across 12 months of always-hot retention, with no rehydration and no waiting on archives. Rehydration is the step of restoring archived data so it can be searched. Nine months falls inside that 12-month window, so on Bronto's description Tomás can search those events directly.